**Is renaming the tool type all it takes to move computer use to Claude Haiku 5.5?**

*Our QA bot drives a virtual desktop on Claude Haiku 4.5. I'm hoping for a one-line diff.*

It takes more than one line. Start by replacing the `computer_20250124` entry in `tools`, which returns a 400 error on Claude Haiku 5.5, with the toolset:

```json
{ "type": "computer_toolset_20260801" }
```

Drop the `computer-use-2025-01-24` beta header that Claude Haiku 4.5 used. You then need the other request and agent-loop changes that make up the migration from `computer_20251124`.

Check zoom as well, because the toolset enables it by default. If your desktop environment doesn't implement zoom, disable it by adding:

```json
"configs": { "zoom": { "enabled": false } }
```